**Gaps between the floor plan and the data**

Mismatches can run either way: a machine on the plan may have no counterpart in the data ("Bandsaw: no asset by that name in the data"), or an asset may be absent from the plan ("HAAS-UMC-01 has no machine on the drawing"). Both kinds are reported for the full drawing, and if neither occurs, that result is stated outright. Shapes without labels are shown too, with a question about whether any is a machine. These checks belong to the floor-view setup in Claude for Manufacturing's `daily-production-report` skill.